**Q: Checklist request: what has to be true of my HCL for Claude Managed Agents on Amazon Bedrock?**

Four things, using the beta Anthropic Terraform provider. First, the provider block sets the platform, region and account:

```hcl
variable "aws_region" { type = string }
variable "aws_account_id" { type = string }

provider "anthropic" {
  platform       = "bedrock"
  aws_region     = var.aws_region
  aws_account_id = var.aws_account_id
}
```

Second, `organization_id` is left out, even though the Claude API requires it. Third, the configuration uses only the provider's Amazon Bedrock types. Fourth, each agent's model is an inference profile ID, for example `us.anthropic.claude-sonnet-5-5`.

Outside the HCL, unset `AWS_BEARER_TOKEN_BEDROCK`, because the provider stops when it's set, and run Terraform as an IAM role rather than an IAM user.